Noor, a graduate student, is working through an agent-hosting notebook cell by cell. She reaches the serverless part and is about to type the account login command into a new cell.

That step belongs in a terminal. For the Modal tier of the Claude Cookbook recipe "Hosting your agent", which deploys a Python Claude Agent SDK agent, `modal setup` opens a browser and can't run from a notebook cell. The one-time setup is:

```bash
pip install modal
modal setup
```

Next she stores her API key as a Modal secret, reading it from `hosting/.env`. The recipe runs this one in a `%%bash` notebook cell:

```bash
modal secret create anthropic ANTHROPIC_API_KEY="$(grep ANTHROPIC_API_KEY hosting/.env | cut -d= -f2)"
```

This creates a secret named `anthropic`, which Modal injects as `ANTHROPIC_API_KEY`. The deploy script finds it with `modal.Secret.from_name("anthropic")`.